**Everyday changes for developers in Claude Code, late November 2026**

Claude Code 2.1.331 (November 23, 2026) and 2.1.332 (November 25, 2026) altered several things that a developer meets in daily work. The command `claude --version` shows which version is installed.

In VS Code, 2.1.331 placed Claude Code commands next to the objects they act on. Notebook cells gained "Add Cell to Chat", which attaches a cell with its outputs or error. Errors and warnings gained the quick fix "Fix with Claude Code", which also appeared on failed tests in the test peek and the Test Results view and puts the problem into the chat box. Source Control gained "Add to Chat" in the right-click menu of changed files. "Resolve Merge Conflicts" was added both to the Merge Changes group and to the editor title of a file with merge conflicts.

Plugin authors received a new manifest field in the same release. A plugin named in `optionalDependencies` installs with the plugin that lists it, yet it can be disabled or uninstalled on its own.

Some confirmation questions were reordered in 2.1.331 as well. The questions for stopping auto-connect in `/ide`, and for running `/clear`, `/compact` or `/rewind` in a subagent's view, were changed to list Yes first. The starting selection remained No, which means that Down followed by Enter answers No.

Linux users got a more specific message in 2.1.332. When images can't be read from the clipboard, the Ctrl+V message names the package to install: `wl-clipboard` or `xclip`.